**Standard error, plus an optional OTLP copy**

Standard error carries the log of a self-hosted Claude Managed Agents server. Under Docker, Kubernetes, or a service manager, that system collects what the server writes there. A further route exists through OpenTelemetry: set `OTEL_LOGS_EXPORTER` to `otlp`, and the server sends its log lines to your OpenTelemetry collector in addition to standard error. Keep in mind that these log lines can identify people.